# Troubleshooting: Claude Code still prompts although sandbox auto-allow is on

**Symptom.** Bash sandboxing, which has the operating system limit where Claude's shell commands write and connect, is running with auto-allow, yet Claude Code asks for approval or blocks a command.

**Background.** Auto-allow removes the prompt for most sandboxed Bash commands, and a number of commands fall outside that majority. A prompt or a block on one of them can be normal behavior. Work through these checks.

1. **Look at how the command starts.** Commands that set a variable first can still be asked about or blocked. This one is an example:

   ```bash
   FOO=bar npm test
   ```

   The assignment `FOO=bar` ahead of `npm test` puts the command in that group.

2. **Find out which tool ran it.** The sandbox covers shell commands from the Bash, PowerShell, and Monitor tools, along with the programs they start. Coverage by the sandbox does not guarantee approval by auto-allow, and Claude Code can still ask about or block PowerShell commands and some Monitor commands.

3. **Check the permission mode.** Claude Code's permission modes include Manual, `acceptEdits`, `auto`, `plan`, `dontAsk`, and `bypassPermissions`. Sandboxed commands run in plan mode or auto mode can still be asked about or blocked. Auto mode is a permission mode in which a classifier reviews requests, so don't confuse it with the sandbox's auto-allow.

If none of the three checks explains the prompt, review your permission rules, since a match on a Bash deny rule or an ask rule can have the same effect.